After a three-month engagement, a freelance translator named Ines left a client's Claude organization. Claude Desktop on her laptop still refuses her personal account, and she wonders whether the refusal lasts forever.

It doesn't. The client turned on **Block other accounts after a member signs in** in the Enterprise Admin Console. That switch makes Claude Desktop block other accounts for a computer login after someone uses the app there signed in to the organization. The block ends by itself at the first app start about 30 days after a user last used Claude Desktop on the device while signed in to that organization. For Ines, the count runs from her last working session in the client's organization.

If she doesn't want to wait, she can sign out, quit Claude Desktop, and delete `saved-org-lock.json` from the application data directory.